Ravi's desktop client collects answers to a server's mid-call questions and files them under tidy names of its own, like `answer1`. The server can't tell which answer belongs to which question.

In the Model Context Protocol (MCP) proposal SEP-2322 (Multi Round-Trip Requests, created 2026-02-03), naming is the server's job. The server assigns the keys of the `inputRequests` map when it issues the requests, and the client sends each response in `inputResponses` under the corresponding key. If a request arrives under `"github_login"`, Ravi's reply reuses that key:

```json5
"inputResponses": {
  "github_login": {
    "action": "accept",
    "content": { "name": "octocat" }
  }
}
```

Every key in `inputRequests` must appear in `inputResponses` with its response. The SEP is Final and serves as a historical record, while the current MCP specification is authoritative.